**I was taught that you can't send a `tool_result` until the tool has finished. Is that always true in the Claude API? Our video-transcoding tool is slow.**

That describes the standard client tool loop, in which your application runs each tool and then returns its output. Async tools are an optional alternative for a slow user-defined tool such as your transcoder. With them, you answer the call with a `tool_result` block before the tool finishes and send its output later.

The standard loop, which runs the tools and continues the conversation while `stop_reason == "tool_use"`, can't stay as it is if you adopt them: using async tools requires changing that loop. Since they are optional, an application that can wait for its tools may keep the standard pattern.